An Amazon S3 bucket or a Google Cloud Storage bucket that you created can serve as the home for a workspace's data, so that the data sits in your cloud account and not in Anthropic-managed storage. Anthropic calls this arrangement customer-owned storage. It belongs to Enterprise Frontier Safeguards (EFS), which is in beta and available under your agreement with Anthropic.